Step-by-step guidance for restyling Claude Code in the Claude desktop app, covering how to connect a computer, select a ready design, and create a personal theme, moving background and buttons, is the job of an item named `personalize`. It ships in the Claude marketplace plugin Modify Your Claude Code Desktop by MakeBox, whose list of included items also names `register.tsx`.